**Reference entry: `client.beta.sessions.events.stream_events` (Anthropic Ruby SDK)**

Given a session ID, this method returns a live feed of that Claude Managed Agents session's events, delivered over SSE (server-sent events). Managed Agents calls sit under the SDK's `beta` namespace. The returned object is consumed with `each`, one event per block call. Its coverage begins at the moment it opens, so create it ahead of the `user.message` that sets the agent working.

```ruby
stream = client.beta.sessions.events.stream_events(session.id)

client.beta.sessions.events.send_(
  session.id,
  events: [{
    type: "user.message",
    content: [{type: "text", text: "Review the auth module"}]
  }]
)

stream.each do |event|
  puts "#{event.type}: #{event.id}"
end
```